**Q: I'm an admin, and there's no Analytics Chat tab under Analytics in Claude. Why?**

Two conditions control access to analytics chat, the feature that lets you ask Claude plain-language questions about your organization's usage. Confirm that your organization is on the Enterprise plan, since that is the plan it's available on. Then confirm that your account has access to the analytics dashboard, because analytics chat uses the same permissions. Seeing the All activity view under Analytics means you have the access you need.

If both check out and you, as an admin, still don't see the "Analytics Chat" tab, contact your Anthropic account team.